**Files.com in the Claude marketplace**

Files.com appears in the Claude marketplace under the tagline "The Secure File Orchestration Platform". What it offers there is an MCP connector, an integration that brings a user's Files.com site into Claude and gives Claude a set of named tools, among them `Find_File` and `Copy_File`. The listing page carries an "Add to Claude" link for the connector.